A team running a recipe-extraction service moved its backend from an earlier Claude model to Claude Opus 5.6 by changing one string, the model ID, to `claude-opus-5-6`. Requests that had worked for months began failing with a 400 error. Their code started Claude's reply with a few characters of its own, required a tool call on every request, and tuned the randomness of the output.

All three habits match settings that can return a 400 error on Claude Opus 5.6: prefill, forced tool use, and sampling parameters. The Opus 5.6 migration guide lists such settings under "Request requirements", so the team should compare its request code with that list:

https://platform.claude.com/docs/en/models/opus-5-6/migration-guide#request-requirements

Claude can also audit the project without changing any files:

```text
/claude-api list what breaks moving to claude-opus-5-6. Don’t edit code.
```